Updating agents and memory stores on Amazon Bedrock with `ant apply` had an exception from the start, in Anthropic CLI version 2.15.0 (2026-12-01). Two fields were transmitted at creation and at no other time, and an attempt to alter either of them was refused by the command. For a memory store the field was `backend`, and for an agent it was `execution_identity`.